Competition problems often ask for an optimal construction, and three general methods help in searching for one: questioning a symmetric arrangement by spreading positions instead of clustering them, using the moment curve to obtain objects in general position, and reading a √n term out of small brute-force cases. The math-olympiad plugin, a competition math solver in anthropics/claude-plugins-official on GitHub, gathers these methods for its math-olympiad skill in a reference file titled "Construction Patterns", stored as `known_constructions.md`.